Complex and open-ended queries are a reason to select Claude over other large language models (LLMs) for customer support chat, provided a team receives them often. According to Anthropic's customer support agent guide, Claude can deal with a wide range of topics and inquiries. It does so without generating scripted responses, and developers do not have to program extensive permutations of user utterances, that is, the many different ways customers might word a request.